The `toolrunner` package in Anthropic's Go SDK backs `BetaToolRunner`, a beta helper that runs Claude API tool use loops, and the runner treats two stopping cases on its own. After a `pause_turn`, the stop reason returned when a server-side tool hits its iteration limit, it resumes the turn by itself. When `max_tokens` cuts off a tool call, the runner does not run that call. Neither behavior needs code from the developer.